**Q: My thread expired and I'm about to resend the saved history. Several old messages still have `cache_control` on their blocks. Send them as they are?**

Clean them up first. On a Messages API message thread (beta, header `message-threads-2026-08-12` on every request), a `cache_control` breakpoint can't be moved or removed once you've sent it. A replay, where you send your full copy of the conversation with `"thread": {"type": "create"}`, starts a new thread, so that is the moment to edit them.

If you placed breakpoints on message blocks yourself, strip them from the earlier messages and keep one on the last block. A request with `thread` can carry at most 4 breakpoints, and a fifth returns a 400 `thread_unsupported_request`, so leftovers can break the replay.